**Textbook passage: image input from the `ant` CLI**

The `ant` command-line tool sends Claude Messages API requests, and `ant messages create` can take a whole request as YAML through a heredoc. That form suits vision requests, where a `user` message holds an `image` block and a `text` block together.

For a local file, the CLI removes the manual encoding step. A path with the `@` prefix is handled automatically: binary files are encoded as base64. The source still declares `type: base64` and a `media_type`.

```bash
ant messages create <<'YAML'
model: claude-opus-5-6
max_tokens: 1024
messages:
  - role: user
    content:
      - type: image
        source:
          type: base64
          media_type: image/jpeg
          data: "@./vision-example.jpg"
      - type: text
        text: What is in the above image?
YAML
```

The `media_type` here is `image/jpeg`. The API also supports `image/png`, `image/gif`, and `image/webp`.

A hosted image uses the other supported source type, `url`. The source names the address in place of carrying data:

```bash
ant messages create <<'YAML'
model: claude-opus-5-6
max_tokens: 1024
messages:
  - role: user
    content:
      - type: image
        source:
          type: url
          url: https://platform.claude.com/docs/images/vision-example.jpg
      - type: text
        text: What is in the above image?
YAML
```

Both commands ask Claude Opus 5.6 the same question about the same picture. In the first, the image travels inside the request as encoded data. In the second, the request refers to it by address. The first command needs `vision-example.jpg` in the working directory, which `curl -sSo vision-example.jpg https://platform.claude.com/docs/images/vision-example.jpg` provides.